Latoya Chua owns a scheduled routine in Claude Code on the web, and her GitHub connection lapsed over a long weekend. She also needs to compare a cloud session's changes against a release branch, which isn't the session's base branch.

The Claude Code 2.1.274 release changed both situations. When the owner's GitHub connection is missing, a routine now skips the run and retries for up to 72 hours. Before, the routine was switched off at the first failed check. Latoya's routine therefore isn't switched off right away, and she has that retry window to restore her connection.

For the comparison, a cloud session's diff view gained a "Compare against" branch picker. She opens the diff, chooses her release branch in the picker, and sees the session's changes against it instead of only against the base branch.